**A Note to a Colleague Starting on the Agents Project**

Welcome aboard. You will spend a lot of time with `ant`, the command-line client for the Claude API, so here is enough to get moving on your first day.

Think of a command as a noun followed by a verb. The resource comes first, the action second and any flags last: `ant <resource>[:<subresource>] <action> [flags]`. When you forget a name, `ant --help` prints every resource, and adding `--help` to a subcommand prints the flags it accepts.

Most of our work touches resources that are still in beta, including agents, sessions, deployments and environments. Their names start with `beta:`, and each level of nesting adds a colon:

```bash
ant models list
ant beta:agents retrieve --agent-id agent_01...
ant beta:sessions:events list --session-id session_01...
```

Run any of those three in your terminal and you will land in the interactive explorer, a fold-and-search text interface for looking through large responses. List and retrieve commands open it by default when they write to a terminal. Use the arrow keys to unfold and fold nodes, press `/` to search, and press `q` to leave. You can also request it by name with `ant models list --format explore`.

The explorer does not appear by default in two situations. Piping a list or retrieve command into another program produces indented JSON. Commands that create or modify a resource default to the `auto` format, which is also indented JSON. In every case, `--format` lets you pick something other than the default.